**Anthropic's built-in tools**

Anthropic's built-in tools on the Claude Platform include web search, code execution and web fetch. These tools run on Anthropic's infrastructure, and they extend an agent beyond the code that the developer has written. The Claude Platform 101 course presents them in its middle part, alongside Skills and MCP servers, as ways to extend an agent.